**Half a minute of tolerance on token timestamps**

Thirty seconds is all the leeway a JWT's timestamps get in Claude Platform's Workload Identity Federation. A token that has already expired, or that appears to be issued or to become valid in the future, is refused once the gap exceeds that skew window. A workload host with a drifted clock can trigger this with an otherwise good token. The claims to inspect are `exp`, which must lie ahead, and `nbf` and `iat`, which must lie behind.